Sandbox limits, allowed MCP servers, and other managed policy values that Claude Desktop on third-party (3P) supplies can stop reaching Claude Code once a machine gets Claude Code managed settings for the first time. By default Claude Code ignores those values, even when the new administrator policy contains only one key that has nothing to do with them. The administrator prevents this by adding a second entry next to the new key in the machine's first managed settings:

```json
"parentSettingsBehavior": "merge"
```